A rollback plan for Agent Skills defines how an organization recovers from a bad update. It has two parts. The previous version of the Skill is maintained as a fallback. Then, if a new version fails evaluations in production, the team reverts to the last known-good version immediately. The plan belongs to the enterprise versioning strategy, alongside pinning production to specific versions.